An insurance brokerage runs a back-office agent that moves through a long renewal job, step after step, with little human input. Its prompts were written and tuned for Claude Opus 4.8, and the developer has set aside two weeks to rewrite all of them before trying a newer model.

Claude Opus 5 fits this workload. It is built for complex agentic coding and enterprise work, and its particular strengths lie in long-horizon agentic tasks, meaning jobs in which the model acts over many steps toward one goal. The planned rewrite does not have to come first, because Claude Opus 5 performs well out of the box on existing Claude Opus 4.8 prompts. The developer can run the current prompts unchanged and then tune the behaviors that most often need it, such as response length and how much the agent narrates while working.